**Reading more requesters than one page holds**

One page of requests for a directory connector holds 20 entries by default and at most 100, set with `limit`. To continue past it, a client sends another request with an opaque cursor in the `page` query parameter. That cursor is the `next_page` value found beside `data` at the top level of the previous response. The pattern applies to the Claude API's List Connector Request Requesters endpoint, `GET /v1/organizations/connector_requests/{directory_connector_id}/requesters`, in the beta Connectors API for Claude Enterprise. Each call needs `anthropic-beta: ce-connectors-2026-09-16`, and organizations with HIPAA readiness enabled have no access.